Testing four model families on every cloud is wearing out the small team behind a patent-search assistant. They want to pick one family for customers who ask that their own reviewers, not Anthropic's, look at what safety monitoring finds.

Those customers are served by Enterprise Frontier Safeguards (EFS), where eligible customers use supported models and a bucket held by the vendor or the customer stores the safety data. Four platforms list EFS models for customer traffic by name: the Claude API, Amazon Bedrock (bedrock-runtime), Claude Models on Google Cloud (Anthropic managed) and Claude Models on Google Cloud (Google managed). Claude Fable is the sole family named on all four, as Claude Fable 5.2, Claude Fable 5.1 and Claude Fable 5.

Standardizing on one of those three covers each platform, in beta on the Messages API. Anthropic's approval to offer EFS is still required.